A senior partner will read the briefing for a diligence meeting in the taxi on the way there, and her assistant needs to know what she will receive.

The `dd-meeting-prep` skill, in the private-equity plugin of Anthropic's anthropics/financial-services repository, produces a one-page meeting prep document with six parts:

1. **Meeting logistics**: who, when, where, duration.
2. **Objectives**: the top 3 things to learn from the meeting.
3. **Question list**: prioritized and grouped by topic, with the must-asks starred.
4. **Benchmarks**: key numbers to reference.
5. **Red flags**: specific items to probe.
6. **Follow-up items**: what to request after the meeting.

The stars show her which questions have to be asked. The repository says that outputs like this are drafts for review by a qualified professional, who is responsible for verifying them.